**Repeated `tool_use_id` values and missed line matches in Inference hooks**

Two surprises can affect an AI security server that scans tool output for a Claude Enterprise organization's Inference hooks. First, one `tool_use_id` may appear on more than one `tool_result` block. Second, a pattern anchored to a line start or covering multiple lines may fail, because the API can insert short text for Claude, for instance a result header or a per-line prefix on output that arrives late. Patterns that match within a single line are preferable. The repeated IDs come from applications that reply to a call immediately and deliver its output later, the feature called async tools.